The Zoom Contact Center API limits requests by endpoint category and account type, according to the rate-limits reference in the Zoom Plugin, a partner-built Claude plugin. Pro accounts get Light 20/sec, Medium 10/sec, and Heavy 5/sec with 15,000/day. Business+ accounts get Light 40/sec, Medium 20/sec, and Heavy 10/sec with 30,000/day. At both tiers the Heavy daily limit is shared with Resource-Intensive APIs.